`currency` is a required field, a string or null, on the supplier bid record defined by the claude-for-manufacturing plugin's supplier-bid contract. It holds the ISO currency code as the supplier stated it. When the bid states no currency the field is null, and the value is never assumed from the supplier's country.